DoorDash gives executive, VP-level sponsorship to the small teams it charters to experiment with AI, co-founder Andy Fang said on "Office Hours with Boris Cherny." Fang either leans in directly or asks executives from engineering and adjacent functions to do so on that particular workstream. The intent is for the teams to feel safe experimenting and pushing, knowing they have backing from senior leadership to do whatever they need to get unblocked.